`--raw-output`, short form `-r`, affects how the Anthropic CLI (`ant`) prints a string. When the result of `--transform` (the flag that applies a GJSON path to the response) is a string, `-r` drops the surrounding quotes, following jq semantics. The two flags are used together to capture a scalar value:

```sh
AGENT_ID=$(ant beta:agents create --name "Support Agent" --model '{id: claude-opus-5-6}' \
  --transform id -r)
```